`capabilities.thinking.types`, returned by the Models API on Claude Platform, lets code check which thinking types a Claude model supports for the `thinking` field of a Messages API request. Read each key by itself. Support isn't a guarantee of acceptance, because a supported value can still be rejected for another reason. Effort is one example: Claude Opus 5 accepts `"disabled"` at `high` effort or lower and returns a 400 error at `xhigh` or `max`.